**Reuse in Claude: artifacts, embedded charts, and Skills**

Claude offers more than one kind of thing that outlasts a single reply, and they behave differently over time.

The first kind is the artifact, an output such as a document, dashboard, or prototype that takes shape in its own window next to the chat. Some artifacts are interactive, and these suit work that comes around regularly. A monthly budget tracker that accepts expenses by category, shows a pie chart breakdown, and warns when spending goes over budget can be built once and then used again. Claude builds dashboards, trackers, and interactive pages on every plan, Free included. Where the artifact lives depends on the plan: paid plans save it in the Artifacts tab, and the Free plan keeps it with the conversation that produced it.

Returning to a saved artifact does not mean that everything in it is current. Claude Docs, the living-document experience on paid plans (on Team and Enterprise, once an admin has turned it on), illustrates this. Claude can draw data from connected tools into charts and diagrams on the page, but those visuals are snapshots. They stay as Claude made them and never refresh by themselves. They change when someone asks Claude to pull fresh data from the connected tools and update the chart.

The second kind of reusable thing is not an output at all. Skills are reusable instruction sets, and their purpose is to teach Claude specialized workflows. An interactive tracker is something a person opens and uses repeatedly, whereas a Skill is a set of instructions for Claude. Someone who needs a tool for a weekly task would ask for an interactive artifact, and someone who needs Claude to learn a specialized workflow would look to Skills.